**What pinning with Update Plugin does to later uploads**

Update Plugin (`POST /v1/organizations/plugins/{plugin_id}`), part of the Plugins API for Claude Enterprise organizations, pins the served version of an organization-owned Plugin, which is the version its members receive. From then on, versions uploaded through the Plugins API are still stored, but uploading them no longer changes what is served. The pin does not cover every route: a version that comes from claude.ai might still change the served version. Pinning cannot currently be undone.